**Q: Where does Shopify data show up in the business pulse?**

It lands in two places. In the business-pulse skill of Anthropic's Small Business plugin, Shopify orders and revenue, covering today and the trailing 7 days, feed the part of the report called Revenue & Sales. Three other Shopify pulls feed the Watch List instead: fulfillment status, refunds and returns, and low-stock alerts on moving products. So the sales numbers appear in Revenue & Sales, while an unfulfilled order, a refund, or a moving product running low on stock appears on the Watch List. The skill says that for a commerce business, Shopify data is the difference between a pulse that describes the owner's day and one that doesn't.